`rbac_group_id` is the single path parameter of the List RBAC Group Members endpoint in the Claude API. Its type is string, and its value is the ID of the RBAC Group whose members the request should return. It sits between `rbac_groups` and `members` in the URL:

```
GET /v1/organizations/rbac_groups/{rbac_group_id}/members
```

The endpoint is part of the RBAC Groups API, which only Claude Enterprise organizations can use.